**Hi all! My hillclimb report shows `cites_sources_correctly` in the legend, cut short and kind of ugly. Must I rename the key in all my scores?**

No renaming is needed; add a `label`. A `Metric` in a `hillclimb/v2` `state.json` has a required `id`, which is the key used in `scores{}`, and an optional `label` for display. Yours has no label, so the report falls back to showing the `id`. The legend has limited width and truncates long text with an ellipsis, so keep the label to 14 characters or fewer:

```json
{ "id": "cites_sources_correctly", "label": "Citations", "kind": "binary" }
```

The scores stay keyed under the long `id`, and the legend reads "Citations", which is nine characters long.